Diego maintains the booking site for a small hotel and wants a bare chat window for guests, with no side panels. Meanwhile, his colleague testing the app wants only the right-hand panel showing. Both are using the Claude Customer Support Agent quickstart from the anthropics/claude-quickstarts repository.

The quickstart's `package.json` has scripts for each layout:

- `npm run dev:left` and `npm run build:left` include only the left sidebar.
- `npm run dev:right` and `npm run build:right` include only the right sidebar.
- `npm run dev:chat` and `npm run build:chat` give just the chat area, with no sidebars.

The `dev:` scripts run the app for development and the `build:` scripts build it. Each script sets the appropriate environment variables before running or building, so neither person edits configuration by hand. Diego runs `npm run dev:chat` while working and `npm run build:chat` when building, and his colleague runs `npm run dev:right`.